Two sentences of an answer are visible in a coding assistant's window when the first model refuses and a different model picks up the request. Those sentences can remain, because the new model carries on from them. The text should be thrown away only when the stream finishes with the stop reason `refusal`, which signals that none of the models answered. This keep-unless-refused rule belongs to streaming with server-side fallback, the Claude Platform beta (header `server-side-fallback-2026-07-01`) that retries a refused request on another model within one API call.